When Claude asks "Which framework?" in Claude Code and a hook should reply `Vue` for the user, the reply is keyed by the question's text and sent back alongside the questions Claude originally posed:

```json
{
  "hookSpecificOutput": {
    "hookEventName": "PreToolUse",
    "permissionDecision": "allow",
    "updatedInput": {
      "questions": [
        {
          "question": "Which framework?",
          "header": "Framework",
          "options": [{"label": "React", "description": "Component library"}, {"label": "Vue", "description": "Progressive framework"}],
          "multiSelect": false
        }
      ],
      "answers": {"Which framework?": "Vue"}
    }
  }
}
```

Because `updatedInput` replaces the entire input, `questions` must be kept. The mapping is the `answers` object of the `AskUserQuestion` tool, returned by a `PreToolUse` hook.